Amara, a data analyst, wants her ticket labeler to give steady answers from run to run. Out of habit from older projects, she starts adding a randomness setting to the request. That does not work with current Claude models: these models, including Claude Haiku 5.5, do not accept the `temperature`, `top_p` or `top_k` parameters.

The Claude Cookbook guide "Classification with Claude" leaves sampling at its defaults and gets consistent predictions by constraining the output format. Its prompt says "Respond with just the label of the category between category tags," and its request in the Anthropic Python SDK ends generation at the closing tag:

```python
response = client.messages.create(
    messages=[{"role": "user", "content": prompt}],
    stop_sequences=["</category>"],
    max_tokens=4096,
    model="claude-haiku-5-5",
)
```

Amara drops the sampling parameters entirely and adopts this tagged, stop-sequence format for her own labels.